**What's the full checklist Anthropic gives for reporting vulnerabilities to other projects?**

Anthropic's article "Preparing your security program for AI-accelerated offense" sets out six rules for anyone reporting findings upstream to open-source projects, dependencies or vendors:

1. State the bug and its impact in plain language.
2. Walk through the code path.
3. Provide a working reproduction.
4. Include a proposed patch you would accept if you were the maintainer.
5. Disclose AI involvement upfront.
6. Defer to the maintainer's judgment.

All six sit under one precondition from the same article: a report should be sent only when a human has verified it and is willing to put their name on it.